Priya maintains a chat backend that tidies stored conversation history before each request, dropping any block type it doesn't recognize. After one response switched models partway through, her next call was rejected.

Her cleanup had removed a `fallback` block. In the beta Messages API (`POST /v1/messages`), this block marks the boundary between content produced before and after a fallback hop, and the server relies on it to validate the assistant turn. It must be sent back in its original position.

When runs of thinking blocks sit on both sides of the boundary, omitting the block merges them into one span that the server cannot validate, so the request is rejected. Moving the block into the middle of a single thinking run is rejected too. Between non-thinking blocks, its placement has no effect on thinking validation. Priya changes her filter to leave `fallback` blocks where they arrived.